The top-level `system` parameter of Amazon Bedrock's Converse API is where system instructions for Claude go in a Converse request. Developers who need to introduce system instructions in the middle of a conversation should turn to the other API on the `bedrock-runtime` endpoint, InvokeModel. It supports mid-conversation system messages on select models, a group that excludes Claude Sonnet 5.